**Q: I'm new to this. If I open the Sentry triage Managed Agents quickstart in Claude Code and ask for help setting it up, where is Claude supposed to start?**

The `CLAUDE.md` file in `managed-agents/sentry` of anthropics/claude-quickstarts sets the order. For a setup or debugging request, it tells Claude to invoke the `/claude-api` skill first. That skill loads the full Managed Agents API reference: agents, sessions, environments, events, webhooks, deployments, vaults and memory stores. Claude is told to treat it as the source of truth for any SDK call or resource file it edits, with the instruction "Don't guess field names." The next step is to read `./skill.md` and walk you through its checklist in order.